After a retry, a lab technician named Oskar still gets an error code when importing his claude.ai history into Claude Desktop on third-party (3P). He plans to quit the app, go to lunch, and describe the problem to IT from memory later.

A diagnostic report gives IT more to work with, and he has to create it before he quits Claude Desktop. The steps are:

1. Go to **Help > Troubleshooting > Generate Diagnostic Report**.
2. Click **Export to file**.
3. Review what the report contains.
4. Send the administrator the report's `.zip` file, along with the code if the import wizard shows one, such as `IMPORTER_EXIT`.

Oskar's administrator can pass the report and the code to the organization's Anthropic representative.